**The onboarding interview in Claude for Manufacturing**

Claude for Manufacturing is a plugin in Anthropic's `anthropics/claude-plugins-official` repository, published as a reference implementation that is not actively maintained. Its `onboarding` skill configures the plugin for a plant through an interview, and the interview is written for people who run the plant: a quality manager, a supervisor, an estimator or a plant manager. An IT admin is not the intended respondent. The skill therefore tells Claude to use the respondent's language and to put one question at a time. When someone answers "I'd have to ask", the skill counts that as a complete answer.

The interview is built to be finished in one sitting, and none of it blocks setup. Any group of questions can be deferred. A deferred group is added to the gaps list, along with the names of the skills that it affects.

Ten groups make up the interview, and they run in a fixed sequence: Systems; Documents; Export folder and dropped files; Time configuration; Vocabulary and report depth; Sites; Capability profile and machining data; Standards, clauses and approved suppliers; Templates; and Commercial rates. The sequence puts material that can be read ahead of material that must be asked, which leaves the user with fewer questions to answer.

Documents collected at Step 2 change how later questions are phrased. If one of them already holds the answer, the skill has Claude ask the user to confirm or correct it and name the file it came from. The skill's own example reads: "Your quality manual says AS9100 Rev D, certificate expiring March 2027 — still right?" The rule is that a user is never asked to retype something they have just handed over.